Claude Code in the Claude Desktop app is reached in three steps once the app has been installed. First, launch Claude. Second, sign in. Third, click the Code tab, which is the name Claude Code goes by inside the desktop application, where it sits alongside chat and Cowork.